**The regional host on Claude Platform on AWS**

A cloud engineer named Dario copied a colleague's command for reading a flagged message. It points at `api.anthropic.com`, but his team reaches Claude through AWS, and he suspects the address is wrong for them.

He is right to change it. On Claude Platform on AWS, Get Review Item, the beta Compliance API endpoint that returns a message Anthropic flagged for an organization to review, is called at a regional URL instead of at `api.anthropic.com`:

```
https://aws-external-anthropic.$AWS_REGION.api.aws/v1/compliance/review/items/$ITEM_ID
```

The path, `/v1/compliance/review/items/{item_id}`, stays the same, while the host contains his AWS region. Dario sets `AWS_REGION` to that region and `ITEM_ID` to the message's ID, such as `msg_...`. The AWS call also replaces the bearer token with AWS SigV4 signing and adds an `anthropic-workspace-id` header.